**All our EFS setup is scripted through the Admin API. Where do I confirm that Anthropic's reviewers are off the workspace?**

That check is in the Claude Console, even when you attached the bucket with the Admin API. Open the Workspaces page, open the workspace's side panel, and look at **Case review by**. It must read **My organization**, which means Anthropic Human Review is off. With Enterprise Frontier Safeguards (EFS, in beta), reviewing Safety Cases is your own team's job.

Turning off Anthropic Human Review can take up to 2 hours, so the field may not change right after your request. If it doesn't read **My organization**, contact your Anthropic account team before you send real traffic to the workspace.